Reddit MCP Buddy is a plugin listed in the Claude marketplace on claude.com. It lets people browse Reddit directly in Claude Desktop, and its listing names three headline activities: searching posts, analyzing users and exploring communities. The listing describes the plugin as bringing "the entire Reddit ecosystem to Claude Desktop," and the page carries an "Add to Claude" button.